**Q: I pointed my Claude Code self-hosted runner at a `--hold-idle-file` path. Do I create the file once, or does it need upkeep?**

It needs upkeep. While the session's leftover processes run, the directory's owner must `touch` the file from the host more often than every three minutes. The first `touch` creates it. For example, in `root`'s crontab:

```text
* * * * * pgrep -x nightly-build > /dev/null && touch /var/lib/claude-hold/hold-idle
```

This runs once a minute and touches the file while any `nightly-build` process exists. Replace the `pgrep` check with your own. It must stop matching when the processes finish, or every idle session on that runner stays held until the `--max-hold-min` cap. The flag needs Claude Code v2.1.311 or later; self-hosted environments are in public beta on Team and Enterprise plans.